# Questions and Answers: Long-Running MCP Requests over Streamable HTTP

These answers follow the Model Context Protocol (MCP) specification, version 2026-07-28.

**How does a client abandon a slow request on Streamable HTTP?**
It closes the SSE response stream, and that act is the cancellation signal. A `notifications/cancelled` message, which stdio clients use for this purpose, is not required or expected on this transport.

**Can the server treat a disconnect as unrelated to the request?**
No. On Streamable HTTP, the server MUST regard a client disconnect as cancellation of that request.

**One request needs more time than the rest. Must the timeout rise for all of them?**
It should not have to. SDKs and other middleware SHOULD allow timeouts to be configured per request, so a slow request can have its own value.

**Do progress notifications extend the deadline?**
They can. A progress notification for a request implies that work is actually under way, and an implementation MAY reset that request's timeout clock when one arrives. Because the reset is optional, a server cannot count on it.

**Could steady progress keep a request alive forever?**
It should not. Implementations SHOULD always enforce a maximum timeout, whatever progress notifications arrive, to limit the damage from a misbehaving client or server.

**What should users and developers see when a request is cancelled?**
An application's UI SHOULD indicate that cancellation was requested. For debugging, both the client and the server SHOULD log cancellation reasons.